The database disk at a podcast-ad marketplace is 70 percent full, and the team wants to go back to a backup of its self-hosted Claude Managed Agents deployment on Kubernetes. An engineer assumes that the backup will overwrite the current data and need no extra room.

It won't overwrite it. A restore needs disk space for two databases, because the current database stays until someone deletes it. The disk may need to grow first.

Besides the backup, its backup key, and the `age` decryption tool, the preparation covers these items:

- The old release's archive and settings are prepared.
- Idle cleanup is turned off.
- A database administrator login is available. Kubernetes deployments need it to create, rename, and delete databases.

The engineer asks the database team for the login and the extra storage before scheduling the work.